A crossword construction tool asks Claude for quick synonyms and also for interlocking theme entries that take real effort. The developer wrote a keyword check that guesses how much reasoning each request deserves.

Thinking on Claude Platform means that Claude works through a problem in thinking blocks before it writes its answer, and it has two modes. Extended thinking is manual: the developer sets a fixed thinking token budget, `budget_tokens`, on each request, which is the number the keyword check was guessing. In adaptive thinking, Claude decides for each request whether to think and how much, so it fits this mix and makes the check unnecessary.

Turning off thinking gives an answer with no up-front thinking, which might suit synonym lookups. It is possible only on the models that allow it.